**Interview exercise: rewriting a travel guide series with Claude Fable 5.2**

*Prompt given to the candidate:* A publisher has 650,000 words of guidebook text and scanned maps. It wants one 200,000-token consolidated edition that reflects changes through September 2026. Can a single request to Claude Fable 5.2 do this?

*A strong answer checks three things.*

**Input.** Claude Fable 5.2 accepts text and images, so the maps are valid input, although the result will be text only. The window is 1M tokens. A candidate who recalls "750k words per million tokens" will say the text fits, but that ratio describes models before Claude Opus 4.7. The tokenizer introduced with Claude Opus 4.7 packs roughly 555k words (about 2.5M Unicode characters) into 1M tokens, so 650,000 words overflows and must be divided.

**Output.** A synchronous Messages API call to Claude Fable 5.2 returns 128K tokens at most, which is short of 200,000. Some candidates propose the `output-300k-2026-03-24` beta header. It raises output to 300k tokens on the Message Batches API, for these models: Claude Haiku 5.5; Claude Sonnet 4.6, Sonnet 5, and Sonnet 5.5; and Claude Opus 4.6, Opus 4.7, Opus 4.8, Opus 5, and Opus 5.5. Claude Fable 5.2 is not named, so the choices are several requests or a batch job on a listed model.

**Recency.** June 2026 is both the training data cutoff for Claude Fable 5.2 and its reliable knowledge cutoff, the date through which its knowledge is most extensive and reliable. September updates should therefore be supplied in the prompt. The less expensive Claude Opus 5.6 and Claude Sonnet 5.6 have a reliable knowledge cutoff of October 2026.

*Verdict:* one request is not enough.